**I'm new to running Claude Code from scripts. Claude set up a Monitor watch and the command kept going. When does it stop, and is Claude doing anything in the meantime?**

A `claude -p` run (Claude Code's non-interactive mode) waits for a Monitor watch until one of two things happens: the watch times out, or the 10-minute cap on background work ends the wait. Whichever arrives first wins. By default a watch times out five minutes after Claude starts it.

Claude isn't idle during the wait: it keeps responding to whatever the watch reports. The 10-minute cap is measured from Claude's most recent turn and can be changed with `CLAUDE_CODE_PRINT_BG_WAIT_CEILING_MS`, in milliseconds.